**My agent has been writing to its Claude API memory store all day, yet the store's `updated_at` hasn't moved. Is that a bug?**

That's expected. The `updated_at` timestamp (RFC 3339) on a `BetaManagedAgentsMemoryStore` tracks changes to the store itself, not to the memories inside it. It advances when you change the store's `name`, `description` or `metadata`, and also when the store is archived. Changes to the store's memories leave it untouched.

So polling a store's `updated_at` won't tell you whether an agent in a Managed Agents session has saved anything new. Memory stores are a beta feature of the Claude API.